**Q: I still think of plugins as a beta thing needing the `ce-plugins-2026-09-01` header. And where did the `set` method for installation settings go in the TypeScript SDK?**

Plugins are no longer limited to beta. Version 1.21.0 of the Anthropic TypeScript SDK, released on 2026-12-14, added support for plugins and plugin marketplaces outside beta. The beta plugins methods stopped sending the `ce-plugins-2026-09-01` beta header in that release, because the API no longer needs it.

The `set` method was renamed. The beta method that writes a plugin's installation setting is called `update` from 1.21.0 on, which matches the name it has outside beta. Replace your beta calls to `set` with `update` when you upgrade.